**My verification emails never show up, and I suspect Amazon SES is still in sandbox mode. Would Proxy Mail QA help with that?**

Yes, that case is covered. The `email-delivery-troubleshooting` skill in the Proxy Mail QA plugin, available in the Claude marketplace, finds out why an app's emails aren't arriving and fixes the cause. It applies to sign-up, verification, login-code, magic-link, password-reset and invite emails. Email providers in sandbox or test mode are among the causes it covers, and Amazon SES is named as one such provider.